**`error.kind()` and `error.error_code()` compared (Claude API Rust SDK)**

`error.kind()` and `error.error_code()` are two methods on an API error in the Claude API Rust SDK, and they answer at different levels of detail. The first returns an `ApiErrorKind`, a general class such as `ApiErrorKind::RateLimit`. The second identifies one specific failure through `anthropic::error::ErrorCode`, for example `EnforcedSpendLimitReached`. Both are called on the error inside `CallError::Api(error)`.

```rust
error.kind() == ApiErrorKind::RateLimit
error.error_code() == Some(&anthropic::error::ErrorCode::EnforcedSpendLimitReached)
```